A support technician at a veterinary clinic chain is chasing a connector that works at one site's setup and fails at another. She suspects that whoever added the failing one left out a request header, but she wasn't there when it was set up.

Claude's Compliance API gives her a number to compare. The `mcp_server_created` activity, which `GET /v1/compliance/activities` returns when an MCP server was added to the organization, has an optional `header_count` field: how many request headers the request declared. She pulls both servers' activities with `activity_types[]=mcp_server_created`, matches them by `mcp_server_name`, and compares the counts.

The field is present when the request declared an auth method or declared no auth, and it is absent otherwise. If `header_count` is missing, she can't read that as zero headers.